Available tools come and go during long agent sessions, but the Claude API's preserved-thinking prefix check reports `tool_set_changed` when a regular tool is appended to the array or an entry is deleted. Retiring a tool therefore leaves its definition in place, and if the model still calls it, the harness returns a normal "not available" error. The block that signals the retirement is `tool_removal`. A newcomer is appended in deferred form, safe only as long as nothing references it, using `defer_loading: true`, and an appended system message introduces it through `tool_addition`.